`end_to_end_dataset.csv` and `retrieval_dataset.csv` are the test datasets for the Promptfoo evaluation in the Retrieval Augmented Generation (RAG) cookbook of Anthropic's claude-cookbooks repository. They hold the same data that was used in the tutorial notebook `guide.ipynb`, split into two files. Each dataset was given an added column named `__expected`, which allows Promptfoo to run assertions automatically for every row.